**Our runbook for a Claude Enterprise MCP tunnel has this pipeline and I don't like pasting things I can't read. What does each part do?**

```bash
openssl x509 -in ca.crt -noout -fingerprint -sha256 | cut -d= -f2 | tr -d : | tr A-F a-f
```

It prints the SHA-256 fingerprint of the certificate authority (CA) certificate in `ca.crt`, so run it from the directory that holds that file.

- `openssl x509 ... -fingerprint -sha256` computes the fingerprint.
- `cut -d= -f2` drops the label before the equals sign.
- `tr -d :` removes the colons.
- `tr A-F a-f` lowercases the hex digits.

When replacing the CA of a server certificate you supplied, run it first on the old CA and record the output. An Owner later revokes the CA with that fingerprint.